Transcripts worth keeping should be exported before the project that holds them is deleted, since the Compliance API cannot recover a deleted remote session. A user's deletion takes the sessions of the project's conversation and threads with it, and a deletion issued through the Compliance API takes the project's remote sessions. This behavior applies to Claude Enterprise projects in the new projects experience.